Streaming with `display: "summarized"` follows a particular sequence on Claude Opus 5.6 and Claude Sonnet 5.6. This `display` value asks the Claude API to return a summary of the reasoning. While the model reasons, the client receives no text. Once the reasoning ends, the summary is delivered in `thinking_delta` events, the stream events that carry thinking text. Everything else in the response streams in the ordinary way, and that includes progress updates, which are also carried in thinking blocks.